**We archived an MCP tunnel last quarter and tried reusing it. Setup answers 400. How do I unarchive? And do all the 400s mean that?**

You can't unarchive it. Archiving a Claude Enterprise MCP tunnel is permanent, so set up a new tunnel.

Other 400 errors from setup have their own fixes:

- **`maximum of 2 non-archived certificates`:** Make room for the new certificate authority (CA) by revoking an unused certificate with an Owner. Requests fail immediately on any install that still uses a revoked CA, until an Owner adds it again or you replace it.
- **A disabled or revoked customer-managed encryption key:** Have the key turned on again, then run setup again.
- **Your organization's configuration:** Contact your Anthropic account team.